# Decision Guide: Does the Lumonic Plugin Cover the Task?

Lumonic is a Claude marketplace plugin that works with portfolio monitoring and reporting data. The questions below match common needs against the uses stated in its listing and the tools that it provides.

**Is the task about LX expressions?** Validating LX expressions is one of the listed uses, as is inspecting source context or traceback links. Three tools carry the `lx` prefix: `lx_validate`, `lx_resolve`, and `lx_traceback_url`.

**Will the result live in a spreadsheet?** According to the listing, Lumonic can be used to generate refreshable Excel formulas. Its two Excel tools are `excel_functions_list` and `excel_formulas_validate`.

**Is a table the goal?** Building portfolio tables is a stated use, and the table-view tools are named `views_table_query_guide` and `views_render_table`.

**Does the question concern reporting progress?** The listing says that the plugin can be used to summarize reporting status and to identify missing submissions.

**Is it still unclear what data exists?** Discovering entities, fields, dimensions, and metrics is also among the uses that the listing gives.

**Are resources or skills needed?** Lumonic offers `resources_list` and `resources_read` for resources, along with `skills_list` and `skills_read` for skills.

Together these questions cover all seven uses in the listing: discovery, portfolio tables, reporting status, missing submissions, LX validation, Excel formulas, and source context or traceback links.